**Recovering when an MCP server rejects argument headers**

Fetching `events/list` again and retrying with the headers required by the up-to-date `inputSchema` is the recovery that SEP-3415, the Model Context Protocol Events extension proposal created 2026-10-05, recommends at SHOULD level. It applies when a Streamable HTTP server has compared a request's `Mcp-Param-*` headers (copies of annotated subscription arguments) with the body and found that they differ. The rejection arrives as HTTP `400 Bad Request` with error code `-32020`, whose name is `HeaderMismatch`.